**Q: What is `latency-optimize` in the claude-api skill actually for?**

It's the skill's latency optimization workflow for applications built on the Claude API, and you reach it with `/claude-api latency-optimize`. Its subject is cutting time per completed task.

The workflow aims for one of two outcomes. The first is a shorter wait that you can trust, meaning a measurement on your workload showed the wait fell and your project's eval showed quality held. The second is a straight answer to whatever you asked. A document about latency is explicitly not the goal, and the workflow is meant to act on your request rather than summarize its own guidance back to you.